**Q: I assumed Claude Desktop's crash reports were full memory dumps. What is actually in the "essential telemetry" that a 3P deployment sends?**

The app sends no memory dumps. Essential telemetry in Claude Desktop on 3P (third-party deployments) means crash, error and performance reports to Anthropic. They include error messages and stack traces, the process that crashed, startup failure reasons, performance timings, and version/OS metadata.

Reports carry two identifiers: a random install ID and the organization ID, which is governed by the `deploymentOrganizationUuid` key. They can also include a few settings, such as the inference provider, and a one-way digest of a session ID. To block these reports, set `disableEssentialTelemetry` to `true` (default `false`, since version 1.2581.0).